The helper `ThinkingConfigParamOfEnabled(budgetTokens)` in the Anthropic Go SDK turns on thinking (Claude's internal reasoning) with a token budget, and its status in the Claude API varies by model. It is deprecated on Opus 4.6 and Sonnet 4.6. It is removed on Fable / Mythos 5/5.1/5.2, Opus 4.7+ and Sonnet 5+, where sending it returns a 400 error. All of these models use adaptive thinking instead, in which Claude decides when and how much to think:

```go
adaptive := anthropic.ThinkingConfigAdaptiveParam{Display: anthropic.ThinkingConfigAdaptiveDisplaySummarized}
thinking := anthropic.ThinkingConfigParamUnion{OfAdaptive: &adaptive}
```